# Configuring Claude Code with environment variables

An environment variable is a named value that a program finds in its process environment. Claude Code reads such variables to control behavior including model selection, authentication, request routing and feature toggles. Variables are one of several controls: many of the same behaviors are also reachable through a field in a settings file, a CLI flag, or a command typed inside a session, such as `/model`.

## Two places to define a variable

The place where a variable is defined determines how long it lasts. A value set in the shell exists for that terminal session only. A value stored in a settings file applies on every run of `claude`, and because Claude Code reads it straight from the file, the way `claude` was launched makes no difference.

Settings files are named `settings.json`, and variables go under the `env` key. If the file doesn't exist yet, create it. This `~/.claude/settings.json` defines two variables:

```json
{
  "env": {
    "API_TIMEOUT_MS": "1200000",
    "BASH_DEFAULT_TIMEOUT_MS": "300000"
  }
}
```

## A variable and a settings key for the same behavior

The `env` block is distinct from the dedicated settings keys that some behaviors also have. Where both a variable and a key exist, no single rule says which Claude Code consults first, since the order differs per key. Two pairs put the variable first:

| Variable (read first) | Settings key (used only when the variable is unset) |
| :- | :- |
| `ANTHROPIC_MODEL` | `model` |
| `CLAUDE_CODE_AUTO_CONNECT_IDE` | `autoConnectIde` |

A user who edits `model` while `ANTHROPIC_MODEL` is set will see the edit have no effect until the variable is unset. Other pairs need to be checked individually, because they may resolve in a different order.